Seeing both a tool call and its outcome inside one assistant turn, with no execution by the application, is normal for tools that Anthropic runs on the Claude API. For web search, the outcome is a `web_search_tool_result` block whose `tool_use_id` points to the call. The outcome is delayed when Claude calls one of the application's client tools simultaneously, and the tool then waits until the client `tool_result` blocks come back in the following request. The call block that works this way, needing no `tool_result` of its own, is `server_tool_use`.